**Paused file hosts and Request a review**

**Paused** is the status a Claude connector's file hosts show after a server URL on the Connectors Directory listing is added or changed. While it shows, Claude stops transferring files. An approval covers the server URLs that the listing had when it was approved, so a new URL falls outside it. Clicking **Request a review** under **File hosts** in the developer portal asks for the hosts to be approved for the new URL. File transfers use an experimental MCP extension.